Daniel writes a configuration tool that turns every blank form field into `null` before sending it. He is about to point it at the settings for his organization's span export and wonders which blanks are safe.

The call in question is the Claude API's Update a Telemetry Destination endpoint, `POST /v1/organizations/telemetry_destinations/{destination_id}`, which edits an OpenTelemetry destination. It accepts `null` only for `display_name`, `traces`, `traces.endpoint_url`, `traces.content_mode`, `traces.max_content_bytes`, and individual values inside `headers`. The `headers`, `state` and `workspaces` fields themselves can't be `null`.

This body is allowed, because the `null` sits on one header value and removes that header:

```json
{"headers": {"x-old-token": null}}
```

Sending `{"headers": null}` is not allowed. Daniel's tool should omit the fields that it doesn't mean to change, since omitted fields keep their stored values, apart from registered headers when the endpoint's hostname or port changes.